The prefix check, which Claude's preserved thinking uses to verify that history ahead of a thinking block is unchanged, does not always surface an edit as an error. A harness that alters sent turns, `system` or `tools` may have run without complaint so far and can still begin returning 400s later. An error-free log today is therefore no guarantee about tomorrow. Two remedies address it: fix the edits so that the history is only appended to, or set `prefix_mismatch_behavior` explicitly on the Claude API requests.